A franchise-management platform generates one assistant per store, and tags each with labels such as region, owner and store number. The generator script keeps gaining labels and connections, so the developer wants validation checks before anything is submitted.

An agent definition in Claude Managed Agents (beta, header `managed-agents-2026-04-01`) has fixed ceilings that the script can test. The `tools` array holds at most 256 entries, `skills` at most 500 and `mcp_servers` at most 20, and no two MCP servers may share a name. The labels belong in `metadata`, which takes up to 16 key-value pairs; a key may be up to 64 characters long and a value up to 512.

```python
assert len(tools) <= 256 and len(skills) <= 500
names = [s["name"] for s in mcp_servers]
assert len(names) <= 20 and len(names) == len(set(names))
assert len(metadata) <= 16
assert all(len(k) <= 64 and len(v) <= 512 for k, v in metadata.items())
```